A solutions consultant has twenty minutes before a call and wants to show both the traveler's screen and the supplier's screen from the travel demo in Anthropic's anthropics/commerce-agents repository, without wiring servers together himself.

One script starts the ACME Travel example, and a flag picks which web apps come up:

```bash
python scripts/run_demo.py travel               # API :8001 + storefront :3001
python scripts/run_demo.py travel --merchant     # API :8001 + portal :3101
python scripts/run_demo.py travel --all          # both web apps over one API
```

With no flag, he gets the API on port 8001 and the storefront on port 3001. With `--merchant`, the same API runs with the merchant portal on port 3101 instead. Since he wants to flip between the two sides during the call, `--all` fits: it runs the storefront and the portal together over one API.